# Pre-window briefing: redeploying a Helm MCP tunnel with a corrected domain

**Scope.** Tonight's work covers a Claude Enterprise MCP tunnel installed with Helm under the name `mcp-tunnel`. Its setup component issues the server certificate, and `tunnel.domain` in `values.yaml` is edited but not deployed. We don't use Argo CD. (A research preview tunnel would need release 3.0.0 or later.)

**The risk.** Setup stored the old domain, so we have to remove it. From that moment until setup passes, new pods can't start. Have the upgrade typed out, unrun, before touching the Secret.

**Staged command.** Fill in the chart version and digest that we recorded. The `--set setup.force=true` flag goes after `-f values.yaml`.

```bash
helm upgrade mcp-tunnel \
  oci://us-docker.pkg.dev/anthropic-public-registry/charts/tunnel:<chart-version>@<chart-digest> \
  -n mcp-tunnel \
  -f values.yaml --set setup.force=true &&
  kubectl -n mcp-tunnel rollout status deployment/mcp-tunnel &&
  kubectl -n mcp-tunnel get pods -l app.kubernetes.io/component=gateway
```

**Go.** Remove the stored domain, then run the staged command immediately.

```bash
kubectl -n mcp-tunnel patch secret mcp-tunnel -p '{"data":{"tunnel-domain":null}}'
```

**Hold point.** Nobody restarts anything until three things are true: setup has passed, any rollout has ended, and the gateway pod listing from the last line of the staged command shows no `Terminating` pod.

**Restart.** The upgrade doesn't always replace the pods, so we finish with:

```bash
kubectl -n mcp-tunnel rollout restart deployment/mcp-tunnel
```

**For anyone reusing this briefing on Argo CD.** Skip the staged `helm upgrade`. Before editing values, turn off automated sync, record `setup.skip` and set it to `false`. Right after the patch, start a full sync and leave `setup.force` out. The hold point and the restart stay the same.